Scheduled routines in Claude Tag have their spend attributed to the person who set the routine up. There is one exception: if the routine's creator can't be identified, the spend goes to the row whose `claude_tag_user_id` is null, which collects spend with no attributable person. These rows come from the beta cost endpoint of the Usage and Cost Analytics API, available on a Claude Enterprise plan, when it is grouped by `claude_tag_user_id`.